**`client.Beta.Compliance.Review.Items.Get` in the Anthropic Go SDK**

`Get` is the sole method on the beta `client.Beta.Compliance.Review.Items` service. It fetches one compliance review item by calling GET /v1/compliance/review/items/{item_id}. The caller supplies a context, the `itemID` string and an `anthropic.BetaComplianceReviewItemGetParams` value, and receives `*anthropic.BetaComplianceReviewItem` along with an error. No `List` method exists for items.

```go
var query anthropic.BetaComplianceReviewItemGetParams
item, err := client.Beta.Compliance.Review.Items.Get(ctx, itemID, query)
```